**Q: I got the MCP Inspector CLI working behind our proxy using environment variables. I assume the web client needs its own proxy configuration?**

It uses the same mechanism. The backend of the MCP Inspector web client treats proxies the way the CLI does when it connects to remote HTTP/SSE servers. `HTTPS_PROXY` and `HTTP_PROXY`, in uppercase or lowercase, determine which proxy is used, and `NO_PROXY` names the hosts that are exempt from it.

There is no Inspector-specific flag to pass for either client. The proxy agent is also loaded lazily in both, which means that running without a proxy costs nothing. The variables that made your CLI runs work are the ones the web client's backend honors.